A payroll vendor ships sample integrations on `claude-sonnet-4-6` in several languages. One option copied from the Python sample won't compile in the others: the one that keeps a chat going when the stored conversation can't take a request.

That option belongs to the SDK thread helper for message threads (beta, header `message-threads-2026-08-12`). Set when the helper is created, it makes the helper carry on without `thread` after a `thread_unsupported_request` error. The spelling follows the language.

The option `unsupported_request_behavior` becomes `unsupportedRequestBehavior` in TypeScript, Java, and PHP, and `UnsupportedRequestBehavior` in Go and C#.

The value `continue_unthreaded` has four other forms:

- Ruby: `:continue_unthreaded`
- Java: `CONTINUE_UNTHREADED`
- C#: `ContinueUnthreaded`
- Go: `BetaMessageThreadUnsupportedRequestBehaviorContinueUnthreaded`

So the Go sample sets `UnsupportedRequestBehavior` to the long constant, and the Java sample pairs `unsupportedRequestBehavior` with `CONTINUE_UNTHREADED`.